Tom sends a request to his coding session from his phone and puts the phone away for a gym class. Afterward he finds the turn finished with nothing done. A prompt asking for his consent about usage credits had appeared while he wasn't looking.

Tom drives Claude Code through Remote Control, which forwards dialogs from the session on his computer to the Claude mobile app and claude.ai/code. The Fable usage-credits consent prompt is one that doesn't necessarily wait. Left unanswered, it can close at the deadline governed by the `dialogExpiry` setting. Claude Code then ends the turn without sending the request, which explains the empty result.

He can answer the consent prompt before it closes, or set `dialogExpiry` to adjust or disable the deadline for forwarded dialogs, which requires Claude Code v2.1.224 or later.